**Walking through every federation issuer in an organization**

To collect all of an organization's federation issuers from the Claude API, make a first request with no cursor, read the cursor that comes back, and repeat the request with that cursor until null is returned in its place. The cursor is an opaque string rather than a page number. In List Federation Issuers (`GET /v1/organizations/federation_issuers`), the response field that carries it is `next_page`, and the optional query parameter that accepts it is `page`.